An independent data consultant planned to spend her day in Tokyo typing code, and she needed titles and times for the hands-on sessions to block out her calendar.

The workshop schedule for Code with Claude: Extended Tokyo, on 11 June 2026, listed 45-minute sessions led by Anthropic staff. They included these four:

- 10:00–10:45: "How we Claude Code," with Jason Schwartz
- 11:00–11:45: "Ship your first Managed Agent," with Koki Yoshida
- 12:00–12:45: "Agents that remember," with Sam Jiang
- 15:00–15:45: "Agent Battle: Mine the most diamonds in 45 minutes," with Liam Plambeck

None of these four overlapped another, though "Agents that remember" fell inside the lunch window, which was listed as 11:45 to 13:30.